**Q: Which headers does the Claude Compliance API's project collaborators call need? I'm used to always sending `x-api-key`.**

For List project collaborators (`GET /v1/compliance/apps/projects/{project_id}/collaborators`), `x-api-key` is listed as an optional header, while `anthropic-version` is a string header with no optional marking, so send it. The reference example for this endpoint does not use `x-api-key` at all. It authenticates with a bearer token in the `Authorization` header, read from an environment variable holding the compliance key:

```bash
-H 'anthropic-version: 2026-10-21' \
-H "Authorization: Bearer $ANTHROPIC_COMPLIANCE_API_KEY"
```

Adding those two header options to a curl request for the endpoint matches the reference example.